**No password field for the metrics scraper**

A weather-alert startup wants graphs of its agent server, and an engineer searches for the credential to give the scraper. None exists. The Prometheus metrics endpoint of a self-hosted Claude Managed Agents server asks for no credential, so the place where it listens decides who can read it.

On a single machine, set this variable and no address:

```
OTEL_METRICS_EXPORTER=prometheus
```

The endpoint then listens on `localhost:9464`, which only the same machine can reach.

The startup runs production on Kubernetes, where the result differs. Turning the endpoint on through the server Helm chart makes it listen on port 9464 of every server pod. Anything with a route to a pod's address can then reach it, unless a NetworkPolicy blocks that traffic. The engineer adds a NetworkPolicy that admits only the scraper.